Forgetting one argument keeps tripping up the developers of a garden-planning app. They agreed that their Claude calls should run in one geography, yet every new feature ships with a call that doesn't say so, and code review has become the safety net.

Claude Platform on AWS, Anthropic's platform accessed through an AWS account, controls the inference geography (where the model runs) at two levels. A single request sets it with the `inference_geo` parameter, for example `inference_geo="us"`, on Claude 4.6 and later models. A workspace sets it with the workspace-level controls `allowed_inference_geos` and `default_inference_geo`.

Configuring `default_inference_geo` covers the forgotten argument, because a request that omits `inference_geo` uses the workspace's default if one is configured. With no default, such a request uses `global`. The team should note the price difference before choosing: US carries a 1.1x multiplier, while Global has standard pricing.